A mobile game studio uses Claude Fable 5.2 to check translated dialogue across many languages. The closing report is a stack of clipped bullets full of labels such as "T2 strings," which the agent coined along the way and nobody else recognizes.

The wording and format instructions in Anthropic's "Communicating clearly" system prompt text fit this problem. They ask Claude Fable 5.2 for plain words in full sentences and forbid terms or abbreviations made up during the work. They also name a style:

```text
Write mostly in the style of ASD-STE100 Simplified Technical English: short sentences, one idea per sentence, active voice, and consistently using the same word for the same thing. Use a paragraph of flowing prose where ideas connect, and keep bullets for lists of separate items.
```

For the studio, the reasoning behind a tone problem calls for prose, and a list of unrelated typos calls for bullets.